At the start of an SSO (single sign-on) flow, a user may be sent to one identity provider connection or may pick one on the next page. The Claude Compliance API logs the start as `sso_login_initiated` in `GET /v1/compliance/activities`, and the destination connection goes in `idp_connection_id`. Whenever no single connection was the destination, as in the pick-on-the-next-page case, expect `null` or no field. Older entries, recorded before the field's introduction, lack it too.